In the standalone Claude Science desktop app, Claude can approve its own actions rather than ask the member for approval on each one. This way of working is called auto mode, and members' use of it depends on an organization setting. To find changes to that setting, query the Claude Compliance API at `GET /v1/compliance/activities` and check `ClaudeOrganizationSettingsUpdated` activities for an `updates` entry of type `claude_science_auto_mode_enabled`.